**Q: Once Claude has written a template skill with ppt-template-creator, does anything check that it actually works?**

The workflow has a step for that. The ppt-template-creator skill, in the financial-analysis plugin of Anthropic's anthropics/financial-services repository, converts a user's PowerPoint template into a reusable skill. Its Step 6, "Create Example Output", tells Claude to generate a sample presentation to validate that the newly generated skill works. The sample is then saved alongside the skill for reference. This step follows the writing of the new skill's SKILL.md in Step 5 and precedes Step 7, where the `skill-creator` skill packages the result into a .skill file.